**Q: We applied the HIPAA configuration for Claude Code and Cowork. I figured that brings Claude Tag, Claude Design and Claude Science under our BAA too. Right?**

It doesn't. Anthropic's Business Associate Agreement (BAA) covers none of those three products. Their availability also differs while the HIPAA configuration is applied to Claude Code (local mode) and Cowork (local mode) on a HIPAA-ready Claude Enterprise plan. Claude Tag, the product that works in Slack, is not available. Claude Design (claude.ai/design) and Claude Science, which is in beta, are both off until an Owner turns them on in Organization settings. Turning either one on lets members use it without adding BAA coverage.